Priya manages a five-person marketing team. Each of them keeps a private chat window open with an AI tool, and each uses it alone for their own tasks. She has heard that some teams now have AI working alongside the whole group, and she wants to understand what is gained by that and how to get her people ready.

Claude Academy offers a course for this question, called "Building Effective Human Agent Teams (Beta)". It explores the benefits of moving from single-player AI, in which a person asks AI for help with tasks and it acts as an assistant, to multiplayer AI, which looks more like building a human-agent team. The course also teaches how to prepare a team for the shift. It is in beta, and Priya can take it without any technical background.